**Q: My understanding is that nobody at Anthropic looks over my Claude Tag gateway configuration before it goes live. Is that right?**

Yes. The README of the Claude Tag custom gateway sample (anthropics/claude-tag-wif-gateway-sample) states that Anthropic does not review your configuration. It names two safeguards. One is the connection check, in which the Claude Tag console sends two probe requests to the gateway and both must get the expected answer. The other is your own verification, such as asking Claude to call `GET /list-services` from a channel and confirming the result in the authorization log. The README also describes the sample as unmaintained code to review against your own security requirements before any production use.